**What a well-designed Claude Code slash command looks like**

A name like fix-issue or review-pr pairs a verb with a noun, and a command so named should do just that one job. Its description should make sense on its own to anyone scanning `/help`. Where particular tool access is needed, the frontmatter should declare it in `allowed-tools`, and the expected arguments should always be spelled out in `argument-hint`. Together, these make up the five "Command Design" best practices for Claude Code slash commands in the plugin-dev plugin's command-development skill (repository anthropics/claude-plugins-official).